A ticketing company's support bot for a summer festival runs on Claude Managed Agents. With the season over, a developer wants to clear the festival's agent and environment out of the way, planning to bring both back next June for new customer conversations.

Archiving does not suit that plan. In Managed Agents, archiving an agent or an environment is permanent, and new sessions cannot reference one that has been archived. If the developer archived the festival agent in September, no session created the following June could use it. The same holds for the environment.

Anything that future sessions will need should stay unarchived, so the festival agent and environment are best left as they are through the off-season. Archiving fits only an agent or environment that is retired for good. Before archiving one, check that no code path still creates sessions that reference it.